An organization's MCP tunnel requests in Claude Enterprise can be received by a party that adds its own certificate authority (CA) to the tunnel, and the TLS session between Anthropic and the proxy won't block this. What the party needs is both tunnel tokens (connect and setup) or an Owner's claude.ai session. One system able to steal either, taking the tokens while they are in transit, is Anthropic's content delivery network (CDN) if it has been compromised.